**One model reasons, another doesn't, identical request**

*I send the same Claude API request to two different Claude models, with no `thinking` parameter in it. One returns a thinking block, the other never does, even on hard problems. What gives?*

Defaults differ by model. On some Claude models, thinking stays off until the request sets `thinking`, so leaving the parameter out produces no thinking block however hard the problem is. Claude 5 and later models, by contrast, think by default.

Check which thinking types your second model supports, then set `thinking` explicitly in its requests. If blocks are still missing on some responses afterwards, look at the other causes: adaptive thinking skipping an easy request, a forced tool call, or a setting changed during a tool loop.